Priya supports laptops at a logistics firm, and while looking through a user's app files she wants to know which one holds the ID that the app gave the machine. Her firm runs Claude Desktop on third-party (3P). The file she is after is `ant-did`, in the app's application-data directory, and it contains the random device identifier. On the macOS laptop in front of her, that directory is `~/Library/Application Support/Claude-3p/`. On Windows it is `%LOCALAPPDATA%\Claude-3p\`, and on Linux `~/.config/Claude-3p/`. The app generates the identifier for the device and OS user account when it first launches in 3P mode. The value holds no name or email address, although Anthropic can link it to an account or its organization if a person signs in to Claude or Claude Console from the app.